The `matter-workspace` intake in Anthropic's commercial-legal plugin (claude-for-legal repository), which runs when a new matter is created, asks for a matter type and a confidentiality level. For commercial-legal the matter types are vendor MSA, customer agreement, NDA, SaaS subscription, amendment, renewal or other. The confidentiality levels are standard, heightened or clean-team, and heightened prompts extra care in cross-matter settings.